# How to change instructions or tools mid-conversation without losing the Claude API prompt cache

Prompt caching in the Claude Messages API lets a request resume from a stored prefix of the prompt. The prefix is built in the order `tools`, then `system`, then `messages`, and a change at one level invalidates that level and the levels after it. To change Claude's setup partway through a conversation, append the change instead of editing the prefix.

**1. Freeze the prefix.** Resend the `tools` array and the top-level system prompt exactly as you first sent them, so the cached prefix still matches.

**2. Check the model.** This technique relies on a mid-conversation system message, an entry in `messages` with `{"role": "system"}`. Only supported models accept it, and Claude Sonnet 5 is not one of them.

**3. Append the change.** For a new instruction, make the instruction the text of the system message. In Python, where `messages` is the conversation list:

```python
messages.append({"role": "system", "content": "Answer in French from now on."})
```

For a new tool, or a revised definition of an existing tool, put the definition in a `tool_addition` block inside the system message. That block needs the `inline-tools-2026-09-15` beta header and a platform that accepts it, and in some cases it still causes a cache miss.

**4. Fall back if the model lacks support.** Either migrate to a model that supports mid-conversation system messages, or edit the system prompt or tools and accept invalidation from that level on.

Editing can cost more than a miss. On Claude models with preserved thinking, a request that sends thinking blocks (Claude's reasoning content) back can get a 400 error after you edit the tools, the system prompt, or an earlier message.